Decagon evaluated various AI models before selecting Claude for its customer support agents. Anthropic's Decagon case study gives two reasons for the choice. The first was Claude's ability to digest complex instructions and act on them. The second was its enterprise-grade security. Decagon is a software platform whose AI agents deliver personalized, 24/7 customer service for enterprises.